"Member limit from groups" is an org-wide setting on Claude Enterprise, found under Spending defaults in Organization settings > Usage. It decides whether the higher or the lower group spend limit applies to a user who is in more than one group that has a limit. Spend limits differ in this way from roles in role-based access controls (RBAC). Roles are additive, and a user who belongs to multiple groups gets the union of their permissions.